Two separate sets of records matter when an employee claims retaliation after blowing the whistle: those about the underlying allegation, and those about any adverse action taken against the complainant after the protected activity. The investigation also collects the original complaint or tip (written, if such a form exists), reviews decision-makers' email and messages from the relevant timeframe, and interviews the complainant, the respondent and whoever made the adverse action decision. These items sit in the whistleblower sources checklist, a template within the internal-investigation skill of the employment-legal plugin in Anthropic's claude-for-legal repository.